**Multi-cloud shop. Is Resumable Messages only on Anthropic's own API?**

It reaches well beyond that. Resumable Messages, the feature that lets a paused Claude turn be continued with a token, is offered in beta on all of these platforms:

- Claude API
- Amazon Bedrock
- Amazon Bedrock (bedrock-runtime)
- Claude Platform on AWS
- Claude Models on Google Cloud, in both the Anthropic managed and Google managed forms
- Microsoft Foundry

Two restrictions concern Bedrock. AWS GovCloud is excluded for both Amazon Bedrock options. On bedrock-runtime, the feature works through InvokeModel only, so calls made through Converse can't use it.